A reader of a command-center page from the Claude for Manufacturing plugin should be able to locate the full record behind an item without any file being uploaded. The page makes that possible by including the record's identifier plus a useful portion of it. That is all the phrase "attaches the NCR" means for a nonconformance write-up, under the plugin's rule that "Attachments are references, not uploads."